**Worked example: matching onboarding topics to Intuit Developer tools**

Consider a developer who has never called the QuickBooks API and adds the Intuit Developer plugin to Claude from the Claude marketplace. The plugin guides users through the onboarding flow for a first QuickBooks API call. Its listing names the topics of that flow and, separately, the tools. The pairings below rest on shared words in the names.

The list of topics opens with developer authentication and workspace selection. A tool named `Intuit_developer_workspace_read` shares its subject with the second of these.

App setup and scope selection follow, a scope being the range of access that an app requests. OAuth setup comes next in the list. OAuth is a standard for authorizing an app's access to a service, and the plugin includes `Intuit_developer_oauth_details`.

For sandbox setup, meaning the preparation of a test environment, the developer finds `Intuit_developer_sandbox_create` among the tools, alongside `Intuit_developer_sandbox_list`, `Intuit_developer_sandbox_reset` and `Intuit_developer_sandbox_delete`.

API discovery and endpoint details come near the end. The two QuickBooks API tools, `Intuit_quickbooks_api_search` and `Intuit_quickbooks_api_describe`, are the closest in name to those topics. The last topic listed is first request generation.

One more tool, `Intuit_developer_connectivity_status`, has a name that matches no single topic in the list. All of this work stays within developer onboarding and API setup, because the plugin is not designed for managing QuickBooks business workflows or production accounting data.